**The Activity Feed gives me a `cagt_` ID. I expected to look it up in a Claude Tag API response to see which Slack channel it is, but I can't find it anywhere.**

You won't find it there. A `cagt_` value is an agent ID, which events use to identify a Slack channel or workspace, and no response from the Claude Tag API (beta, Claude Enterprise organizations only) includes it.

Use the feed to translate it. Look for the `ccr_agent_slack_binding_created` event whose `agent_id` matches your ID. That event holds Slack's own IDs in `slack_team_id` and `slack_channel_id`, and `slack_channel_id` is empty when the agent is a workspace. This lookup works only if the feed recorded that binding event.